**Worked example: reaching Claude through a signed-in gateway from Rust**

A team routes its Claude API traffic through `https://gateway.example.com`, which accepts OAuth access tokens from the company's sign-in service. The Anthropic Rust SDK (beta) supports this through `credentials()`, a `ClientBuilder` method that takes an async token-fetching function. The `oauth2` crate does the token exchange.

```rust
// cargo add anyhow oauth2
use anthropic::{ClientBuilder, credentials::AccessToken};
use oauth2::{
    ClientId, ClientSecret, TokenResponse, TokenUrl,
    basic::BasicClient,
    reqwest::{self, redirect},
};

#[tokio::main]
async fn main() -> anyhow::Result<()> {
    let token_url = TokenUrl::new("https://auth.example.com/oauth/token".into())?;
    let oauth = BasicClient::new(ClientId::new("my-client-id".into()))
        .set_client_secret(ClientSecret::new("my-client-secret".into()))
        .set_token_uri(token_url);
    let http = reqwest::Client::builder()
        .redirect(redirect::Policy::none())
        .build()?;

    let client = ClientBuilder::from_env()
        .base_url("https://gateway.example.com")
        .credentials(async move || {
            let request = oauth.exchange_client_credentials();
            let token = request.request_async(&http).await?;
            let access_token = AccessToken::new(token.access_token().secret());
            anyhow::Ok(match token.expires_in() {
                Some(lifetime) => access_token.expires_in(lifetime),
                None => access_token,
            })
        })
        .build()?;
    Ok(())
}
```

Four pieces matter. First, `http` is the HTTP client for token requests, and `redirect::Policy::none()` turns redirects off so that the client secret is never passed along to a different address. Second, `.base_url()` sends API calls to the gateway. Third, the closure calls `exchange_client_credentials()` to obtain a token and wraps its secret with `AccessToken::new`. Fourth, the lifetime is optional: `.expires_in(lifetime)` is applied when the sign-in service reports one, and otherwise the token is returned as it is.

From then on the SDK client manages the token. It caches the value and refreshes it in two situations, before expiry and after a 401 response.